**Recovery table for non-`tool_use` stop reasons**

`stop_reason` values other than `tool_use` never lead to running a tool when a Claude API client uses `eager_input_streaming` (unbuffered, unvalidated tool input), because the call may be cut off. Each value has a specific next step.

| `stop_reason` | Action |
| --- | --- |
| `max_tokens` | Retry with a larger `max_tokens` |
| `model_context_window_exceeded` | Shorten the conversation |
| `pause_turn` | Continue the turn |
| `refusal` | Stop |
| `schema_enforcement_failed` | Stop |